Claude Whiteboards (beta) lets you ask Claude to reorganize a board or find its gaps. For reorganizing, ask Claude to regroup the board by theme or to turn it into a timeline. For gaps, ask what's missing between two steps. Claude answers that question by adding its suggestions to the board itself, where they are left for you to check.